**What did NBIM get out of using Claude?**

Time, according to Anthropic. Its October 30, 2025 article "Building AI agents for financial services" reported that employees at Norges Bank Investment Management (NBIM) were saving hundreds of cumulative hours per week by using Claude. The savings came from analytical and operational tasks. The word "cumulative" matters here: the hundreds of hours were a total across NBIM employees each week, not an amount saved by each person. Anthropic offered the NBIM result as an example of AI agents in financial services delivering concrete business value beyond pilot programs.